**We never upgraded, yet we see bearer tokens**

*Odd thing: our Bedrock Mantle service is on an old Anthropic SDK, but its API key is already in `Authorization: Bearer`. I believed that only started with API version `2026-10-21`.*

Nothing is wrong. Several clients sent their API key as a bearer token before that version:

- Python `AnthropicBedrockMantle`
- TypeScript `apiKey` in `@anthropic-ai/bedrock-sdk`
- C# `ApiKey` in `MantleAwsClientOptions`
- Go `APIKey` in `bedrock.MantleClientConfig`
- PHP `Anthropic\Bedrock\MantleClient`
- Ruby `Anthropic::BedrockMantleClient`
- Java `apiKey` on the `AwsBackend`, `BedrockBackend` and `BedrockMantleBackend` builders

For these, the SDK releases for `2026-10-21` leave the key's header as it was. The move from `X-Api-Key` to `Authorization: Bearer <key>` affects clients such as the standard Claude API client that reads `ANTHROPIC_API_KEY`.